Eric Pace, Head of AI at Cox Communications, named two barriers to getting the company's 15,000 colleagues to adopt AI. "The first barrier to adoption is literacy, and the second is leadership support," he said in Anthropic's June 25, 2026 Q&A. In his view, a company will not see the adoption it needs unless its leaders talk about AI, use it, and demonstrate publicly that the tools are there to amplify the work people do and not to take jobs.